# Worked example: a first hookify rule for rm -rf

This example follows the getting-started flow from the help for hookify, the plugin in Anthropic's anthropics/claude-plugins-official repository that turns markdown rule files into hooks against unwanted behavior.

**Step 1: describe the behavior.** Run the `/hookify` command with an explicit instruction:

```
/hookify Warn me when I try to use rm -rf
```

Given an instruction, `/hookify` analyzes the request and creates the appropriate rule file. That is one of three ways to make a rule. The second is writing a file such as `.claude/hookify.my-rule.local.md` by hand. The third is running `/hookify` with no arguments, which analyzes the recent conversation to find behaviors to prevent.

**Step 2: trigger it.** Ask Claude to run `rm -rf /tmp/test`. You should see the warning. Nothing has to be restarted between the two steps: hookify's hooks are already loaded and read rule files dynamically, so a new rule applies on the next tool use.

**Step 3: refine it.** Edit `.claude/hookify.warn-rm.local.md`. One available setting is what the rule does on a match, chosen with the `action` field in the frontmatter. With `action: warn`, the message is shown and the operation is allowed. With `action: block`, execution is prevented:

```markdown
action: block
```

**Step 4: add more.** Create further rules as you encounter other unwanted behaviors. Additional example rules are in the `${CLAUDE_PLUGIN_ROOT}/examples/` directory.